Triage, search, and free/busy lookups all reach past the email that is currently open, so they require approval, given once, to read the user's mailbox. Some organizations restrict that approval to an administrator. These are features of the Claude for Outlook add-in, whose installation can involve the Microsoft 365 administrator too: a user may need permission to install store add-ins, or may need the administrator to deploy the add-in.